Mei, a department administrator, holds an Admin API key with the `read:plugins` scope for her own Claude Enterprise organization. A colleague in a sister organization sent her that organization's ID, and when she added it to her request for a plugin release she got a 404.

That response is expected. On the Get Plugin Version endpoint of the Claude API's Plugins API, only a `read:org_audit` or `read:compliance_org_data` key created for all of a parent organization's linked organizations can use the `organization_id` query parameter to read a different organization. Every other key may pass only its own organization's ID there, and naming another organization returns a 404. Mei's key can read her own organization; reading the sister organization through `organization_id` needs one of those parent-wide keys.